**With a human approving every call, can I treat Claude's browser and desktop actions as fully vetted?**

Not fully, because approvals in the beta SDK toolsets (Python and TypeScript) work from partial information. In the browser toolset, an approval rests on the last state report from your driver. The page can change after that report, and the SDK doesn't look at it again before the call runs.

In the computer toolset, the `confirm` callable receives the tool's name and input but not the screen. A `left_click` at some point could be harmless or could complete a purchase, and those two values can't tell you which. Choose the tools that need approval according to the applications Claude can reach on that desktop.